**Q: I'm writing a parser for `sources` in Claude Tag API responses. Do I need null checks on the ID fields?**

Not on the ID value, but you do need to branch on `type`. A source, in the Claude Tag API (beta, Claude Enterprise only), is an object that names the level a setting's value comes from:

```json
{"type": "slack_workspace", "slack_workspace_id": "slws_011CZkZnWa7xPc3uJfZe5LgT"}
```

If a type has an ID field, that field is never `null`. Two types carry no ID field at all: `slack_default`, meaning your organization's Slack defaults, and `default`, meaning the built-in default. The whole source can still be `null` for an unset setting other than instructions in a read of stored values.